**`SDL2VideoRenderer`: constructor and destructor**

`SDL2VideoRenderer` is the SDL2 example class in the Zoom plugin's Video SDK Linux guide, part of Anthropic's knowledge-work-plugins repository. Its constructor calls `SDL_Init(SDL_INIT_VIDEO)`, opens a resizable 1280x720 window, and creates a renderer with the `SDL_RENDERER_ACCELERATED` flag. The destructor destroys the texture, the renderer and the window, then calls `SDL_Quit()`.

```cpp
SDL2VideoRenderer() {
    SDL_Init(SDL_INIT_VIDEO);
    window_ = SDL_CreateWindow("Zoom Video", 
                               SDL_WINDOWPOS_CENTERED, SDL_WINDOWPOS_CENTERED,
                               1280, 720, SDL_WINDOW_SHOWN | SDL_WINDOW_RESIZABLE);
    renderer_ = SDL_CreateRenderer(window_, -1, SDL_RENDERER_ACCELERATED);
}
```